**Valid advisors for Claude Fable 5.2 and Claude Mythos 5.2**

In the advisor tool (beta), the advisor model has to be at least as capable as the executor, the model that it advises. A Claude Fable 5.2 or Claude Mythos 5.2 executor consequently accepts two advisors: `claude-fable-5-2` and `claude-mythos-5-2`. Any other choice, Claude Fable 5.1 and Claude Mythos 5.1 included, returns a 400 `invalid_request_error`. Claude Managed Agents applies the same requirement to an agent's advisor, so its `model` needs updating when the agent's own model changes to one of these.